# How to respond when Claude Code stops over limits, credits or login

Follow these steps when Claude Code displays a message about usage, spending or your account.

1. **Check for a credits message with a direct fix.** `Usage credits ran out before the response was finished.` is resolved by adding usage credits. `Out of usage credits · waiting for auto-reload` calls for waiting first, and you add usage credits if the request still fails after the wait.

2. **Check whether your organization is paused.** For `Usage is paused for your organization`, contact Anthropic support. The instructions are at https://support.claude.com/en/articles/9015913-how-to-get-support.

3. **See whether the message is a usage limit error.** The Claude Code error reference groups these messages under usage limits:
   - `You've hit your session limit` and `You've hit your weekly limit`
   - `You've hit your Opus limit` and `You've hit your Sonnet limit`
   - `Usage credits required for 1M context`
   - `Server is temporarily limiting requests`
   - `Request rejected (429)`
   - `Credit balance is too low`
   - Spend-limit messages such as `You've hit your monthly spend limit` and `This request exceeds your group's budget`

   Note that `Server is temporarily limiting requests` begins with the word "Server" but is a usage limit error, so the server errors heading is the wrong place to look for it.

4. **Rule out authentication.** Messages about signing in form their own category. `Not logged in · Please run /login`, `Couldn't save your login` and `Sign in again to take your previous account or API key off the config file.` are authentication errors, and their recovery steps are under the authentication heading.